A friend's instructions said to pick a read-only setting on the role's permissions tab, but the developer at a shift-swapping app company sees no such setting in claude.ai. His organization is on a HIPAA-ready Enterprise plan.

The plan explains the gap. Organizations on a HIPAA-ready Enterprise plan do not get the **Security posture** row on the **Admin permissions** tab of custom roles. **Can view** and **Can manage** are settings in that row, so they are missing too.

When custom roles have no **Security posture** row, only three roles give access to the Security posture page: **Owner**, **Primary owner**, and a custom role with **Owner access**. Each of them can see the page, attest, clear attestations, and turn the page off and on. A role gives this access only if Security posture is available to the organization.